**Decision guide: where does a request header belong in Claude Desktop on 3P?**

Administrators of Claude Desktop on 3P (the desktop app in third-party mode) have more than one place to attach a header to model requests. The right place depends on what the value is and how widely it varies.

**A routing or tenant value that is the same for every user.** Use `inferenceCustomHeaders`, which the app labels "Custom inference headers". It is an object that maps header names to values, it has existed since version 1.8089.0, and its headers go out with every model request. Credentials must stay out of it, since the key is stored and distributed as plain configuration.

**A token, or a value that differs per user.** Have the credential helper produce it. The helper is the executable whose absolute path is set in `inferenceCredentialHelper`. Rather than printing only the token, it prints JSON with a `headers` field:

```json
{"token": "...", "headers": {"Name": "Value"}}
```

That object must be the whole of standard output, with no banner, prompt or log line around it, and the script must exit with code `0`. When no headers are needed, the token by itself is the other accepted output.

**A value that differs per chat, task or Code session.** Neither mechanism above can do this. `inferenceCustomHeaders` cannot give one chat, task or Code session its own header value, and the helper script cannot either. A tag in `usageTags` can.

**The same header in both places.** If `inferenceCustomHeaders` and the helper script conflict over a header, the helper script's header takes priority.